# Code Review: Bash and Code Execution Entries for a Beta Claude Messages API Request

**Submitted `tools` array** for `POST /v1/messages` (beta):

```json
[
  {
    "type": "bash_20250124",
    "name": "shell",
    "allowed_callers": ["code_execution_20250522"],
    "strict": true
  },
  {
    "type": "code_execution_20260120",
    "name": "code_execution",
    "input_examples": [],
    "defer_loading": false
  }
]
```

**Comment 1: the name `shell`.** The bash tool's name is fixed. Both versioned definitions, `bash_20241022` and `bash_20250124`, use `"bash"`. The model calls the tool by that string, and `tool_use` blocks carry it.

**Comment 2: the caller value.** `code_execution_20250522` is a real code execution tool type, but `allowed_callers` does not list it. On bash and code execution definitions the array takes `"direct"`, `"code_execution_20250825"`, `"code_execution_20260120"` or `"code_execution_20260521"`. Use the version declared in the second entry.

**Comment 3: `input_examples` on code execution.** This field, an array of maps, belongs to the bash definitions. None of the code execution versions lists it. Their optional fields are `allowed_callers`, `cache_control`, the boolean `defer_loading` and the boolean `strict`. Remove it.

**Approved as written.** `strict` is valid on the bash entry, since either bash version accepts `allowed_callers`, `cache_control`, `defer_loading`, `input_examples` and `strict`, all optional. `defer_loading` is valid on the code execution entry.

**Revised array:**

```json
[
  {
    "type": "bash_20250124",
    "name": "bash",
    "allowed_callers": ["code_execution_20260120"],
    "strict": true
  },
  {
    "type": "code_execution_20260120",
    "name": "code_execution",
    "defer_loading": false
  }
]
```